A freelance photographer named Tomás is about to add a social media plugin to Claude, and he has a practical question: how will it reach his accounts, and what will he have to log in to?

For the Metricool Social Media Management plugin from Metricool Software S.L., the marketplace listing answers directly. Its skills "work through the Metricool connector and your Metricool sign-in." So two things carry the work: the Metricool connector, and Tomás's own Metricool sign-in. Whether a skill is scheduling his first post, reading his last 30 days of results or finding his best posting times, it goes through that route. If he wants to confirm the link is in place, the plugin's metricool-get-started skill checks the connection and shows which brands and networks are connected.